**Reviewing a teammate's Rust PR that adds async tools to our Claude agent. What should I check the SDK calls against?**

Async tools let the application answer a slow call right away and send the real result later. In the Rust SDK, the three pieces should look like this:

```rust
// Client with 10 retries
anthropic::ClientBuilder::from_env().max_retries(10).build()?

// Wait tool, which Claude calls when it has nothing else to do or say
.add_tool(WaitTool20261101::new().max_wait_seconds(600))

// A result that marks the call as still running
call.result("...").status(ToolResultBlockParamStatus::Running)
```

Then search the diff for `error_result()`. That helper sets `is_error`, and a `tool_result` block on the Messages API can't have both `status` and `is_error`. A result that carries `status` must therefore not come from `error_result()`. Also confirm that each running call later gets another `tool_result` with its outcome.